Declan launched the starter chatbot from Claude Academy's course "Building with the Claude API", typed "hello", saw some text scroll by, and was ready to move on to the Model Context Protocol (MCP) lessons. A freelance web developer with little spare time, he counted any output as a pass.

The course asks for a stricter baseline check. Declan should type a question whose answer he can verify on sight, such as "what's 1+1?", and confirm that the answer is actually 2. A reply merely appearing is not enough. A correct reply proves three things at once: his Anthropic API key works, the dependencies work, and the chat loop works. It says nothing about the document tools, since those have not been built at the starter stage.